Marcus, a product-minded VP who rarely codes, once tried to get a feature live using an AI agent alone. He stalled before writing anything useful because his laptop setup would not cooperate, and he has assumed ever since that the attempt was hopeless.

DoorDash co-founder and CTO Andy Fang hit the same wall. In Anthropic's Office Hours interview with Boris Cherny, he recalled his first experience with Claude Code: he set out to code actual production features without asking anyone for help. He did not make it to production unaided, because he could not get the agent to understand how to configure his local environment correctly.

He did the same thing again later, probably at the beginning of 2026 by his recollection, and "it just worked." Fang said he then got to a point where he was shipping to production in five different languages.